The `report-pack` skill in Anthropic's Small Business plugin tells Claude to hand over its results as one message in a fixed order: first the report pack summary, then the `business-pulse` context snapshot in two or three lines, then the workbook. Sending two separate deliverables is forbidden. In the skill's words, "A pack and a pulse arriving apart is two things to read; together it is one briefing."